`approve(e anthropic.BetaManagedAgentsStreamSessionEventsUnion) bool` is an example of a function that you write yourself when using Claude Managed Agents with the Go SDK (beta). It receives the streamed event for a paused tool call and decides by asking a person or applying your own rule. With nobody attending, it should deny. The calling code begins at deny and moves to allow only when `approve` returns true.

```go
result := anthropic.BetaManagedAgentsUserToolConfirmationEventParamsResultDeny
if approve(current) {
    result = anthropic.BetaManagedAgentsUserToolConfirmationEventParamsResultAllow
}
```